Two kinds of evidence can vanish while a team investigates a Safety Case, the report of a potential policy violation in the Enterprise Frontier Safeguards beta. Transcripts expire, which is the reason to save copies of those you need. The events of a Claude Managed Agents session can also be lost, with no way back, if someone cleans up too early. Anthropic's recommendation is to hold on to the session until your response is in and only then consider deleting the session.